**We rebranded our GitHub org, and my rename handler never fired**

*My code catches `repository_renamed` on Claude Tag Bundle updates. After `oldco` became `newco`, sending `oldco/*` slipped right past it. Why?*

An organization rename produces a different error code. When a GitHub organization is renamed, Update Bundle Repositories in the Claude Tag API (beta, limited to Claude Enterprise organizations) answers its former `owner/*` entry with `repository_not_available`. The `repository_renamed` code is what you get for a renamed repository, and possibly a transferred one. An `owner/*` entry names every repository that the GitHub App reaches in that organization. To get the current form, call Get Bundle Repositories, whose entries use GitHub's names at request time. One exception applies: the former entry can be accepted if another connected GitHub organization took the name.